A finance director at a staffing agency is reviewing next year's advertising budget. Click counts do not help him. He wants to know what it costs to win a client and whether each channel brings in more than it spends.

The Windsor.ai for CRM & Pipeline plugin in the Claude marketplace reports measures that tie ad spend to sales results in the CRM (customer relationship management system). By campaign, it reports cost per lead, cost per opportunity and cost per won deal. By channel, it sets closed-won revenue against ad spend. It also reports the funnel from impressions to won deals, pipeline by stage, and win rate by source. For his review, the director would look at cost per won deal to compare campaigns, and at closed-won revenue against ad spend to compare channels.